Raindrop Triage is described by Raindrop as its "expert investigator for AI applications". Through Raindrop's MCP server, which is listed in the Claude marketplace, a user can hand an investigation over to Triage as an alternative to querying the data themselves. Raindrop claims that this carries a user from "something looks off" to a code fix without leaving their editor.